Months ago, Ingrid, a site reliability engineer, added a permission rule letting Claude Code's `Monitor` commands run without asking. She now works in auto mode, where a classifier reviews commands, and she notices that Monitor commands get reviewed even though her rule is still in place. She suspects a broken configuration.

Nothing is broken. Claude Code 2.1.236, released on August 19, 2026, improved auto mode so that `Monitor` allow rules are set aside while auto mode is active. As a result, Monitor commands are reviewed the same way as Bash commands.

Ingrid does not need to rewrite the rule. The setting-aside lasts while auto mode is active, so on 2.1.236 or later she should expect her `Monitor` allow rule not to exempt those commands from review in that mode.